**How does `anthropic` for Ruby decide what counts as breaking?**

*Writing our dependency update policy. Can I read the gem's version numbers the usual way, and is there any fine print?*

The `anthropic` gem, Anthropic's Ruby SDK, follows SemVer (semantic versioning) conventions, so the usual reading applies. One point deserves a line in your policy: the package considers improvements to its `*.rbi` and `*.rbs` type definitions to be non-breaking changes. Those files are non-runtime, meaning that they describe types for tooling such as Sorbet, which reads RBI.

An improved type definition can therefore arrive without a new major version. If your project checks types against these files, run the type checker on every update of the gem, including the small ones.